# Code review: an `agents.json` file for Claude Code

The pull request adds a file of subagent definitions and a script line that loads it through Claude Code's `--agents` flag.

```json
{
  "-reviewer": {
    "description": "Expert code reviewer. Use proactively after code changes.",
    "prompt": "You are a senior code reviewer. Focus on code quality, security, and best practices.",
    "tools": ["Read", "Grep", "Glob", "Bash"],
    "model": "sonnet"
  },
  "debugger": {
    "description": "Debugging specialist for errors and test failures.",
    "prompt": ""
  }
}
```

```bash
claude --agents ./agents.json
```

**Blocking: the launch line.** This starts an interactive session, where Claude Code refuses a file path for `--agents`. Paths are accepted only in non-interactive mode, on v2.1.281 or later. Change it to `claude -p --agents ./agents.json "Review my changes"`.

**Blocking: the key `-reviewer`.** Every top-level key is an agent's name, with the definition as its value. Names shouldn't start with `-`, so call it `code-reviewer`.

**Question: the empty `prompt` on `debugger`.** The `prompt` field is the agent's system prompt, the JSON counterpart of the markdown body in a subagent file. Leaving it empty is valid from Claude Code v2.1.281 onward. This definition also has no `memory` field, so selecting it as the session's agent with `--agent` leaves the session's system prompt unchanged. Please confirm that this is intended.

**Reply on your follow-up idea of adding `color` and `experimental`.** Neither is accepted in `--agents` JSON. Claude Code ignores both rather than rejecting them. Besides `prompt`, the usable fields are `description`, `model`, `effort`, `tools`, `disallowedTools`, `permissionMode`, `mcpServers`, `hooks`, `skills`, `memory`, `initialPrompt`, `maxTurns`, `autoCompactWindow`, `background`, `omitClaudeMd`, and `isolation`.